**"Calculate the square root of 3 using JavaScript"**

A user makes this request without naming any tool, and the application gives no direction about which one to pick. Claude sees that the request calls for running code, so it turns to a JavaScript execution tool to get the result. The decision to use it belongs 100% to the model. This is the pattern of the tool primitive in the Model Context Protocol (MCP): tools are functions that Claude, rather than the app or the user, chooses to call.